# Per-server options in Claude Desktop's `managedMcpServers`

In Claude Desktop's managed configuration, the `managedMcpServers` key holds the MCP server entries that an organization deploys. Entries come in kinds, among them local, remote and web search. Two releases in October 2026 added options that apply to a single entry, each limited to certain kinds.

**Starting switched off.** Claude Desktop v4.29.0 (2026-10-27) gave remote entries `defaultState`. With the value `"off"`, the connector stays out of a person's sessions until that person turns it on under Connectors in the + menu. Applied to a connector already in use, `"off"` turns it off for everyone who has not switched it on.

**Waiting for a tool call.** The same release added `toolTimeoutSec` to local and remote entries. It is the number of seconds, from 5 to 3,600, that Claude waits for one tool call to that server, and it takes the place of `mcpToolTimeoutSec` for that server. These two members could appear together inside a remote entry:

```json
"defaultState": "off",
"toolTimeoutSec": 600
```

**Differing by operating system.** Also in v4.29.0, local, remote and web search entries gained `platformOverrides`, which supplies a different command, arguments, environment or helper on Windows, macOS or Linux. Any setting that the override omits keeps the entry's own value. A mistake under any one operating system drops the server on every device, and earlier releases use the entry's own settings everywhere.

**Passing arguments to a helper.** Claude Desktop v3.6556.1 (2026-10-22) added argument lists for an entry's helper script: `headersHelperArgs` on remote and web search entries, and `envHelperArgs` on local entries. It also began giving the helpers, `oauth.clientSecretHelper` included, the entry's `name` in `CLAUDE_CODE_MCP_SERVER_NAME`. Earlier releases ignore the lists and run the helper with no arguments.